**Leaf version: what it marks and what you need**

Leaf version refers to the first byte of an entry (a leaf) in the Access Transparency transparency log (beta). It identifies the set of fields that the leaf commits to. One log may contain several versions, so a verifier rebuilds the candidate entries for an event and accepts the event when its inclusion proof matches one of them. Tracking versions is unnecessary. The requirement is an `axt-verify` release able to rebuild the newest version that your log writes.